# Worked example: the circuit breaker trips in openshell-policy

Consider a staging setup of the openshell-policy reference (anthropics/claude-quickstarts) with proposals on, so a Claude Managed Agents session in an OpenShell sandbox can ask for more network access. `grow` decides each proposal, and it contains a circuit breaker.

**Denied connections pile up.** The agent fetches a page that causes many blocked connections, and OpenShell drafts rules for them. The breaker ignores these drafts: a denied connection is not a request, and a fetched page could cause any number of them.

**The session keeps asking.** Its own requests are refused repeatedly. These count toward `max_rejections`, tallied since the session was last resumed. A request that the Claude reviewer called suspicious, whether rejected or escalated, would also have triggered the breaker.

**The stop runs.** The breaker calls the same code as `agentpolicy stop`. After the ledger entry is written, `UpdateConfig` hot-reloads an empty network policy (about eight seconds to take hold in testing), `StopSandbox` ends the worker and its tools, and `user.interrupt` goes to the session with the operator's API credential. The interrupt is last because by itself it is not a stop. `grow` checks for a stop before every decision, so the stop is honoured at once, mid-pass.

**The session is refused later.** The poller requests a graceful stop of its work item, which stays `stopping` with no worker to finish it. The session remains parked on the refused tool call; in testing, nothing requeued it within nine minutes.

**What is untouched.** The stop covers this host's ledger and the sandboxes its gateway lists. Another host's dispatcher and the agent's sessions on cloud environments carry on, and nothing is held, archived or revoked at the Managed Agents API.